**A striking transcript is not a verdict**

After a history-edit fix, a reviewer opens one replayed conversation and finds that it looks far better than before, while a colleague points to a different one that looks worse. Neither observation settles whether the fix stays. For Claude API models with preserved thinking, such as Claude Mythos 5.2, the verdict rests on results across all replayed conversations, including the share that break and the turn where the first break occurs. That whole collection, the unit of the decision, is called the slice.